**How does a fresh token reach an agent that is already running?**

Your back end has just refreshed a Linked billing customer's OAuth tokens (Claude Platform OAuth beta), and the agent in the sandbox needs the new access token. Stopping the process is unnecessary with the SDK, which notices each new token where it was written. The back end overwrites the same file that it filled before the agent started, immediately after the refresh. That file is the credentials file of a configuration profile, a format that Claude Code, the Claude Agent SDK, and the Anthropic SDK can each read.